**Only the first model's cache reads are credited**

How much of a retry is credited depends on what the refusing Claude model read from its cache. That part is credited and nothing beyond it, which explains why cache writes can appear in the billing for a retry that succeeded and whose token was accepted. In Claude Platform's fallback credit beta (header `fallback-credit-2026-07-01`), this outcome is reported as `usage.fallback_credit.status` with the value `redeemed`.